**The "Get started with Claude Managed Agents" quickstart runs everything in a cloud environment. Is that just for demos, with self-hosting being the real setup?**

The cloud environment is the default option, and it is the right starting point for anyone who is new to Claude Managed Agents (beta) or unsure where tools should run. An environment sets where your agent's tools and code execute. In the cloud option, Anthropic runs an isolated container for each session with common languages and tools already installed, so you host nothing. The alternative is a self-hosted sandbox, where tool calls run on your own machines. Pick that only if tools must run on infrastructure you control. Without that requirement, keep the setup that the quickstart uses.